Validating GraphQL or Liquid code, searching documentation and accessing API schemas are three of the tasks handled by a single Shopify plugin with 18 skills. Those skills also extend to Hydrogen storefronts, Polaris UI extensions and managing a store through a command-line interface (CLI). Merchants as well as developers are covered by its onboarding guidance. The plugin with this range, as described in the claude.com plugin marketplace, is Shopify AI Toolkit.